**My two-model Claude setup beats the single model at its default effort. Can I call that a win?**

Not yet, because the default is one point and the bar is the whole curve. Baseline each Claude model tier at several effort levels and plot score against spend. A multimodel configuration, whether an advisor or an orchestrator, has to beat the single model's entire curve of score against spend.

The order matters too. Draw the single-model curve first and look for a gap that changing effort can't close. Only if that gap exists should you add the multimodel strategy that fits the work. After adding it, re-run the same evaluation suite and compare the new result with the curve.